**Q: I'm new to TypeScript. How do I read one field out of an MCP tool result now that the result type is `unknown`?**

Check the shape first, then read the field. After SEP-2106, the Model Context Protocol (MCP) proposal created on 2026-01-06, a tool result's `structuredContent` is typed `unknown` because it can be an object, an array or a primitive. TypeScript needs a narrowing guard, meaning a check that establishes what the value is, before it allows property access. With `result` holding the value returned by `client.callTool`:

```typescript
const sc = result.structuredContent;
if (sc && typeof sc === "object" && !Array.isArray(sc)) {
  const temp = (sc as Record<string, unknown>).temperature;
}
```

The three conditions rule out missing or `null` values, primitives and arrays. Inside the block, the cast to `Record<string, unknown>` lets the code read `temperature`, whose own type is still `unknown`.